An instructor grades student submissions with an Agent SDK script. Before each run she deletes the `.claude` folder and `.mcp.json` from every submission by hand, so that nothing a student configured gets executed.

One option replaces that chore. Passing `settingSources: ["user"]` in TypeScript, or `setting_sources=["user"]` in Python, skips the working directory's settings, hooks, and `.mcp.json` servers.

She still needs to check her own account. The user-level hooks and MCP servers of the account that runs the process continue to run, and they run in the working directory. If one of her user-level hooks has a relative path as its command, such as `./check.sh`, it runs the `check.sh` found in the student's directory. Claude can also still read the submission's files and be influenced by them, so isolation technologies apply to untrusted contents as well.